**How participants use the learner workbook**

The learner workbook in Claude Academy's AI Fluency for pK-12 Train the Trainer kit is given to participants so that they can follow along with the session. In it they review key points and work through the exercises as they go. They can also download or print their responses, which lets them keep their work after the session ends.